**I read that domain proof can get stuck when an organization already has 20 domain names. Should I worry before publishing our Linked billing app? Anthropic invoices us, and we've never bought prepaid credits.**

That message appears in the dialog box for proving a domain, a step that your organization doesn't go through. Under invoiced billing, which is the setup you describe, publishing a Linked billing app involves no domain proof. The app doesn't need a homepage either, and its redirect URIs aren't held to the redirect URI rule.

Check client authentication instead, because it must already be set up when you publish. These exemptions apply only to organizations that Anthropic invoices for API usage. Linked billing is part of Claude Platform OAuth, currently a beta.